A prompt whose opening differs on each call can never reuse an entry in Claude's prompt cache, because reuse requires a byte-identical prefix. Two kinds of value commonly cause this on the Claude API. One is a unique identifier placed near the start of the content: a request ID, Python's `uuid4()` or JavaScript's `crypto.randomUUID()`. The other is a current-time reading in the system prompt, from `time.time()` or `datetime.now()` in Python or `Date.now()` in JavaScript. Moving such values past the last `cache_control` breakpoint, or dropping them, restores a stable prefix.